# Questions and answers: when Claude Code's Chrome automation gets stuck

These answers cover Claude Code connected to a browser through the Claude in Chrome extension, for example with `claude --chrome`.

**Claude was working on a page and its browser commands stopped. What comes first?**
Check Chrome for a JavaScript dialog blocking the page, whether an alert, a confirm or a prompt. Close it and tell Claude to continue.

**There's no dialog. What next?**
Ask Claude to create a new tab and try again. If the commands still fail, restart the extension by turning it off and back on in `chrome://extensions`.

**Should I log out of the extension to reset it?**
Not as an early step. Logging out costs you the shortcuts and scheduled tasks saved in the extension, so try the other fixes for connection errors first, such as restarting Chrome and Claude Code and running `/chrome` to reconnect.

**When is logging out the right move?**
It is how you change the extension's claude.ai organization, which must match the one Claude Code uses. Run `/status` in Claude Code and read the `Organization` row. Then log out in the extension's settings, log back in, and select that organization.

**My task involves a native Mac app, not a website. Can the Chrome integration handle it?**
Use a different feature. Computer use in Claude Code controls native macOS apps and is meant for tasks that can't be done in a browser.